Validation of `injection_location` rejects two kinds of input with a 400 error when an `environment_variable` vault credential is created or updated in Claude Managed Agents (beta). One is any change that would leave `header` and `body` both disabled, since a credential needs at least one location enabled. The other is an explicit `null`, whether passed for the whole object or for either field. For the `null` case the error message advises "omit the field instead".